**Q: I've got my JWT. How do I hand it to the Zoom Windows Meeting SDK and wait for the answer without hanging forever?**

The Zoom plugin's Windows Meeting SDK example does this in a function named `AuthenticateWithMessageLoop`. It stores the token in `AuthContext.jwt_token`, calls `SDKAuth`, and returns false if the call gives anything other than `SDKERR_SUCCESS`:

```cpp
AuthContext context;
context.jwt_token = jwt;

if (authService->SDKAuth(context) != SDKERR_SUCCESS) {
    return false;
}
```

It then waits for the authentication callback in a loop. Each pass pumps Windows messages with `PeekMessage`, `TranslateMessage` and `DispatchMessage`, checks elapsed time with `std::chrono::steady_clock` and gives up after 30 seconds, then sleeps 100 milliseconds so the CPU doesn't spin.